The 5-minute TTL (time to live) of Claude prompt caching breaks even at two requests on models whose cache reads cost about 0.1× base input: a 1.25× write plus a 0.1× read totals 1.35×, against 2× uncached. On the same models the 1-hour TTL needs at least three requests, where a 2× write plus 0.2× of reads totals 2.2×, against 3× uncached. Read prices differ by model, and cheaper reads, such as 0.05× on Claude Opus 5.6, move both break-evens proportionally.